`POST /v1/organizations/invites` is the Claude Admin API endpoint that invites a person to a Claude Enterprise (claude.ai) organization. Three companion endpoints handle the invitation afterward:

```text
GET    /v1/organizations/invites
GET    /v1/organizations/invites/{invite_id}
DELETE /v1/organizations/invites/{invite_id}
```

The two `GET` endpoints track invitation status, across all invites or for a single one. The `DELETE` endpoint withdraws an invitation before it is accepted. Reading needs the `read:members` scope on the Enterprise Admin API key, while creating and withdrawing need `write:members`.